**Claude Managed Agents features in Anthropic PHP SDK 0.17.0 to 0.29.0**

Claude Managed Agents (CMA) support in the Anthropic PHP SDK grew over several releases. Version 0.17.0 (2026-04-23) added the Memory public beta. Version 0.20.0 (2026-05-06) added multiagents, outcomes, webhooks and vault validation. Self-hosted sandboxes, with sandbox helpers, came in 0.23.0 (2026-05-19). Deployments and environment variable credentials were added by version 0.29.0 (2026-06-09).